A travel itinerary service wants its Claude requests handled somewhere in the European Union, with no preference among regions there. The developer currently rotates between two hand-picked European regions so that the service doesn't depend on just one.

Claude Models on Google Cloud (Google managed) has an endpoint type for this: multi-region. Requests go to any region inside one broad geography, which gives data residency within that geography and higher availability than a single region. Two values exist:

| Geography | Region value | Host |
| --- | --- | --- |
| United States | `"us"` | `aiplatform.us.rep.googleapis.com` |
| European Union | `"eu"` | `aiplatform.eu.rep.googleapis.com` |

The developer replaces the rotation with one Python SDK client:

```python
from anthropic import AnthropicVertex

client = AnthropicVertex(project_id="MY_PROJECT_ID", region="eu")
```

A cURL request would use the `eu` host from the table. On Claude 4.5 and later models, multi-region endpoints cost 10 percent more than global endpoints.